Claude Tag read-only mode, which limits manual changes in claude.ai and Slack, is turned on by an organization owner in claude.ai. The setting is labeled **API / Terraform read-only mode** and sits on the **Advanced** tab of Claude Tag's **Slack** page, at https://claude.ai/admin-settings/claude-tag/channels/slack?scopeTab=advanced. It supports pipelines that call the Claude Tag API, which is in beta and available only to Claude Enterprise organizations.